**Q: Self-hosted sandboxes for Claude Managed Agents: GA yet? Which platforms?**

They are in beta, under the Managed Agents beta header `managed-agents-2026-04-01`. A self-hosted sandbox runs the agent's tool calls on your own infrastructure, through a worker process that you operate. The feature is offered on three platforms, with beta status on each:

- Claude API
- Claude Platform on AWS
- Claude Models on Google Cloud (Anthropic managed)

Google Cloud comes with an extra condition. On Claude Models on Google Cloud (Anthropic managed), you write the worker yourself, and your worker calls the Environments Work endpoints.